# Which switch do I need? Settings, flags and variables in the Claude Agent SDK for TypeScript

**"I want faster responses on Google Cloud."** Pass `fastMode` in `settings`, and expect the fast mode price. Version 0.3.352 brought this to Claude Models on Google Cloud (Anthropic managed), where a session gets fast mode on Fable only by starting or resuming on Fable. For Google Cloud's Agent Platform, 0.3.354 changed sessions with that setting to run fast on Opus 5.6, the new default, billed at the fast mode price.

**"My `/code-review` output lost its small findings."** Add `--include-nits` or `--include-pre-existing`. Version 0.3.352 changed the command, on Opus 5.5 and Fable below max effort, to search for missed bugs and hide minor findings, and those flags show them.

**"Prompt suggestions became rare."** Set `CLAUDE_CODE_ENABLE_PROMPT_SUGGESTION=true` to receive one after each turn. Version 0.3.349 reduced what `promptSuggestions` sends after 8 consecutive turns without any action by the user.

Each switch lives in a different place, as this summary shows:

| Goal | Kind of switch | Name |
|---|---|---|
| Fast mode | Entry in `settings` | `fastMode` |
| Minor review findings | Flag on `/code-review` | `--include-nits`, `--include-pre-existing` |
| A suggestion every turn | Variable | `CLAUDE_CODE_ENABLE_PROMPT_SUGGESTION=true` |